Three rules govern entries in `git.allowed_hostnames`, the setting that determines which Git hosts a session's repositories can be on in self-hosted Claude Managed Agents. Hostnames match exactly, with no wildcards. An entry doesn't extend to its subdomains. Each entry allows port 443, or else the single port that it names, as `git.example.com:8443` does. The setting has no default, and a server without it accepts no repositories. Its environment variable is `CMA_GIT__ALLOWED_HOSTNAMES`.